Accepted and ignored: that's the treatment one Claude API endpoint gives the Linked billing `billing_policy` field. Linked billing is the beta Claude Platform OAuth feature for charging requests to a customer's Claude organization. On this endpoint, a request with the `user-profiles-billing-2026-10-01` beta header may carry the field, yet the field does nothing there, whichever payer it names. The endpoint is token counting, `/v1/messages/count_tokens`.